Before drafting a grant proposal, a postdoc in materials chemistry needs an overview of what has been published on his topic. He has been pasting abstracts into a chat one at a time and asking for summaries.

The **Claude Science** plugin, part of the **Claude Science: Research and analysis** set in Claude, covers this work: it finds and checks papers, reads long PDFs, and makes figures. It brings skills, meaning sets of instructions that Claude loads when a task calls for them. To use one of this plugin's skills, he asks for what he wants in the chat, in plain words:

```
Use Claude Science to review the literature on this topic.
```

He can replace "this topic" with his actual research question.